Compaction (in beta) summarizes a conversation in one of two modes, and each mode determines where Claude Opus 5.6 needs the raised `max_tokens` (at least 16,000, or at least 64,000 with streaming at `xhigh` or `max` effort). On demand, the limit goes on the request that asks for the summary, and the application should handle the case where the summary is missing. At a token threshold, the limit goes on every request that turns compaction on, because a lower value can cut off or drop the summary with no error.